**`/claude-api user-profiles` writes code; links remain your step**

`/claude-api user-profiles` is a subcommand in Claude Code that adds user profiles, which attribute Claude requests to end customers, to your code. What it writes puts each user profile ID in the place your cloud platform requires. Linking accounts, projects or organizations is outside its scope. When you make those links, settle first on the organization that will hold your user profiles, because you can't unlink an account or project yourself.

```
/claude-api user-profiles
```